Trying a different system prompt for a single run in Claude Managed Agents does not require editing the stored agent. The agent object holds the `model`, the `system` prompt and the `tools`, yet one session can override those settings for itself alone. The change lasts for that session only. It is requested at session creation through the `agent` parameter, using the form named `agent_with_overrides`.